An office manager's team wants Claude Tag sessions to call a Google service as the shared scheduling account, not as an anonymous robot account. A Claude Tag Bundle credential with `auth.type` of `"gcp_service_account_key"` fits: it sends an access token that Claude Tag gets with a Google Cloud service-account key. The `subject` field is the email address of the Google Workspace user to act as, and null acts as the service account itself. The `scope` field holds one or more OAuth scopes separated by spaces.

The administrator changes an existing credential of this type through the Claude API's beta Update Bundle Credential endpoint, including `key` because other `auth` fields change:

```json
{
  "auth": {
    "type": "gcp_service_account_key",
    "key": "<JSON key file contents>",
    "scope": "<first scope> <second scope>",
    "subject": "scheduling@example.com"
  }
}
```